Claude Opus 5.5 defaults to `medium` effort on the Claude Platform, where effort is a per-request setting that trades cost for intelligence. Anthropic compared it at that default with Claude Sonnet 5.5 at its own default, `high`, on 478 problems from a subset of the SWE-bench Pro coding benchmark. Opus 5.5 solved about 5 percentage points more tasks and cost about twice as much. It also did slightly more work per task than Sonnet 5.5. Scores on this subset are not comparable to the public SWE-bench Pro leaderboard.